"Candidate" is the status of any newly released Claude Platform feature, model or setting that might lower latency. It earns a test if it could mean fewer calls, a shorter time to first token (TTFT), fewer output tokens, faster output, or less time spent outside the model. It keeps that status until two things happen: it is classified by what it changes, as a request and display setting, a loop and output change, or a tradeoff, and it passes the same eval that established levers must pass.